Cowork is one place to run the workflows of the Claude for Small Business plugin, such as the /monday-brief, /close-month and /plan-payroll skills. It is not required, though. Someone who doesn't see Cowork can open a new conversation in Claude and go through the same steps there. In either place, the plugin needs to be installed and set up in Claude before a short prompt will start one of its workflows.